Someone who resolves or reopens a Claude Security finding may own the scan project (`"owner"`), have been added individually (`"member"`), belong to an organization the project is shared with (`"organization_share"`), administer the organization's security scanning (`"organization_admin"`), or hold an all-projects capability like "Manage all projects" that covers every project in its workspace (`"organization_capability"`). The Compliance API feed, `GET /v1/compliance/activities`, reports that basis, or `"unspecified"`, in `access_via` on `claude_security_finding_updated`. Expect no value for automated changes, for changes involving no project relationship, or for events that predate the field.